**Q: My call to create a Claude Tag Bundle timed out. I'm sending the same name, so surely a retry is harmless?**

A retry can leave you with a duplicate. Names are not unique: two Bundles (named sets of access Claude can use in Slack) can share a `display_name`, so repeating the beta Create Bundle request, `POST /v1/organizations/claude_tag/bundles`, creates a second Bundle.

After a timeout or a 5xx error, wait briefly, then list the organization's Bundles before you send the request again. If the Bundle you wanted already appears in the list, you don't need to resend. The check is worthwhile because a duplicate can be deleted only in claude.ai, not through the Claude Tag API.